**Security review question on Enterprise Frontier Safeguards storage: does the S3 bucket policy force TLS, and why does the S3 service itself get write access?**

TLS is enforced. In the bucket policy from Claude Platform's Enterprise Frontier Safeguards (EFS) Terraform setup file, the `RequireTls` statement denies `s3:*` to every principal, on the bucket and its objects, when `aws:SecureTransport` is `false`.

The service grant exists so that S3 Inventory can deliver its reports. `S3DeliversInventoryReports` allows `s3.amazonaws.com` to call `s3:PutObject` under `inventory/` and `safeguards-data/inventory/`, and only when all of these conditions hold:

- `aws:SourceAccount` is the bucket's AWS account.
- `aws:SourceArn` matches the bucket's ARN.
- `s3:x-amz-acl` is `bucket-owner-full-control`.